A real-estate search service in Go has Claude fetch lengthy neighborhood reports, and the developer wants them cached. The beta tool runner in the Claude API's Go SDK executes tools and wraps each output in an outer `tool_result` block, which it offers no hook to modify.

`cache_control`, the marker that enables prompt caching, can go on the inner content blocks that the handler returns. The handler is the function passed to `toolrunner.NewBetaToolFromJSONSchema`, and `SearchDocumentsInput` is the application's own input type:

```go
func(ctx context.Context, input SearchDocumentsInput) (anthropic.BetaToolResultBlockParamContentUnion, error) {
	return anthropic.BetaToolResultBlockParamContentUnion{
		OfText: &anthropic.BetaTextBlockParam{
			Text:         fmt.Sprintf("Found 3 documents matching: %s", input.Query),
			CacheControl: anthropic.NewBetaCacheControlEphemeralParam(),
		},
	}, nil
}
```

Here the marker sits on the inner text block. The outer block's `cache_control` is not currently settable through the Go runner.